Structured outputs are a Claude Platform feature that makes Claude's responses follow a schema supplied by the developer. A schema is a description of the shape the data must have, such as which fields exist and what type each one holds. The feature exists for applications whose code parses Claude's answer. In such an application, a single missing field can break the step that comes next, and structured outputs address that problem by holding the response to the schema.